**Do I make a fresh user profile when a customer re-approves?**

*An instruction says to have the customer "approve again." I was going to create a new profile and start from scratch. Right move?*

No. In Linked billing (beta), where customers pay for your product's Claude usage through their own Claude organization, "approve again" has a precise meaning. You send the customer through the same approval they completed when they first linked, you use their existing user profile, and you don't unlink them beforehand.

"Link again" is a different term. It means following the separate "Link a customer again" procedure, which covers each case. Check which phrase an instruction uses: adding a refresh token calls for approving again, while a customer whose tokens you use must link again after the operator service account changes.